Around 18% of cost disappeared when six customer support prompts were moved from Opus 4.8 to Opus 5.5 with nothing altered except the model ID. Each prompt still held one deliberately planted prompting anti-pattern. The stated reason for the drop was that Opus 5.5 charges less than Opus 4.8 for input tokens and for prompt cache reads, where a saved prompt prefix is read back instead of recomputed. Anthropic reported this figure in Lance Martin's "Reducing cost and improving performance with Claude Platform", first published September 8, 2026 and afterwards updated to include Opus 5.5.